A freelance developer, Marcus, clones a new client's repository and wants Claude Code to keep working until a backlog of labeled issues is empty. The `/goal` command worked for him in his own projects, and he can't see why its availability would depend on which workspace he is in. To him it looks like an ordinary command.

Underneath, `/goal` is a wrapper around a session-scoped, prompt-based Stop hook, which fires after every turn. The evaluator that judges his completion condition is therefore part of the hooks system. For that reason Claude Code makes `/goal` available under the same workspace trust rule that governs hooks in settings files.

If the command isn't available in the new repository, workspace trust is something for Marcus to check. Two hook settings also make it unavailable: `disableAllHooks` being `true` after settings precedence applies, and `allowManagedHooksOnly` in managed settings.